**zoom_events_ticket_types:write:admin**

`zoom_events_ticket_types:write:admin` is a classic Zoom OAuth scope in the Zoom Events group, described as "View and manage event ticket types". The scopes reference in the partner-built Zoom plugin (anthropics/knowledge-work-plugins) associates five APIs with it: Create an event ticket type, Update ticket type for an event, Delete a ticket type, Update registration questions for an event, and Update registration questions for ticket type.